**Narrowing plugin usage to certain products, groups or users**

To see plugin usage for one RBAC group on either Claude Code or Cowork, combine conditions: values within one dimension are alternatives (OR), and separate dimensions must all match (AND).

```
filter[]=product:claude_code&filter[]=product:cowork&filter[]=rbac_group_id:{id}
```

Results can be narrowed by `plugin_name`, `product`, `rbac_group_id` or `user_id`; any other dimension gets a 400. Up to 100 `dimension:value` conditions fit in one request. On the beta Claude API endpoint `GET /v1/organizations/analytics/plugins`, this is the job of the `filter[]` parameter.